**Looking for a way to work with company spend from Claude**

Priya runs finance for a small design agency. Her company keeps its spending in Ramp, and she already uses Claude for other work. She wants to know whether the two can be used together, and where she would set that up.

The Claude marketplace has a listing for Ramp, at claude.com/marketplace/plugins/ramp. Its one-line description reads: "Analyze spend and handle expenses, bills and approvals in Ramp." That line covers the analysis Priya wants and the everyday handling of expenses, bills and approvals.

To get it, she opens that page and clicks the button labeled "Add to Claude", which opens in a new tab. The listing then describes connecting a Ramp account, which is the step that links her company's spending to Claude.